Six thin colored lines run close together on a factory planner's production chart. When her Python tool enlarges a region and saves it as JPEG for Claude, the colors bleed and neighboring lines blur into each other.

Chroma subsampling can cause this. With 4:2:0 subsampling, a JPEG keeps half the color detail, which can smear 1-2 px colored chart lines in a magnified crop. The Claude Cookbook's zoom tool, which crops and magnifies image regions on Claude's request, saves its JPEG crops with the Pillow options `quality=92` and `subsampling=0`. The second option keeps full chroma resolution.

```python
buffer = BytesIO()
image.save(
    buffer, format=format,
    **({"quality": 92, "subsampling": 0} if format == "JPEG" else {})
)
```

In this code from the recipe's `pil_to_base64()` helper, `image` is the Pillow image and `format` is `"JPEG"` or `"PNG"`. The two options are passed only for JPEG.